# Code review: loading Claude benchmark results into a cost dashboard

The pull request adds Python records holding Anthropic's SWE-bench Pro results. The field names belong to the dashboard, not to the Claude API.

```python
RESULTS = [
    {"model": "Claude Fable 5.1", "problems": 478, "solved_pct": 92.3,
     "usd_per_solved_task": 1.19, "cost_basis": "invoice"},
    {"model": "Claude Fable 5.2", "problems": 463,
     "cost_basis": "invoice", "same_grading_as_others": True},
]
```

**Comment 1, Fable 5.1 numbers.** The values are right: 92.3% solved and $1.19 USD per solved task, over 478 problems. Add `"runs": 1` and the date. They come from one run at default effort on August 26, 2026.

**Comment 2, `cost_basis` on the first record.** "invoice" misdescribes the method. Anthropic priced runs the way a customer's organization is metered under prompt caching: for every request, the prior prompt was counted as a cache read and the new tokens as a 5-minute cache write. Token counts came from the runs' own usage records, and the result was checked against a customer ledger. Use `"metered_per_request"`.

**Comment 3, `cost_basis` on the second record.** Use `"estimate"`. For Claude Fable 5.2 that metering was applied to the token totals of a whole attempt, not to individual requests. Also record one run at `low` effort and one at `high`, the model's Messages API default.

**Comment 4, `same_grading_as_others`.** Set it to `False`. Fable 5.2 was graded in containers without network access, while Claude Fable 5.1 and Claude Opus 5.5 were graded with it. The Fable 5.2 comparisons share the 463-problem set and not the grading setup.

**Comment 5, the planned Opus 5.5 row.** Beside Fable 5.2, use the existing Opus 5.5 runs recounted over 463 problems: two at `medium`, two at `high` and one at `xhigh`. Keep 478-problem records in a separate view.